# Questions and answers: credentials and success signals in the Zoom Meeting SDK for Windows

The answers below reflect the Windows Meeting SDK skill (zoom-meeting-sdk-windows) in the partner-built Zoom plugin from Anthropic's knowledge-work-plugins repository.

**Where do credentials go?**
The skill's quick start keeps them in `config.json`. The JWT token is stored under `sdk_jwt`, and the remaining keys are `meeting_number`, `passcode` and `zak`. The values printed in the skill are placeholders, and `zak` is an empty string.

**At which stage is the JWT used?**
It is used in AuthSDK, the second of four stages. InitSDK comes before it, while JoinMeeting and the raw data subscription come after. AuthSDK leads to an OnAuthComplete callback and JoinMeeting to an onInMeeting callback.

**How does the app know that initialization worked?**
`InitSDK` returns an `SDKError`, which the skill's example compares with `SDKERR_SUCCESS` after filling an `InitParam` under `using namespace ZOOM_SDK_NAMESPACE`:

```cpp
InitParam initParam;
initParam.strWebDomain = L"https://zoom.us";
initParam.strSupportUrl = L"https://zoom.us";
initParam.emLanguageID = LANGUAGE_English;
initParam.enableLogByDefault = true;
initParam.enableGenerateDump = true;

SDKError err = InitSDK(initParam);
if (err != SDKERR_SUCCESS) {
    std::wcout << L"InitSDK failed: " << err << std::endl;
    return false;
}
```

**How does the app know that authentication worked?**
The result arrives at a listener class derived from `IAuthServiceEvent`, in its method `onAuthenticationReturn(AuthResult ret)`. The value `AUTHRET_SUCCESS` signals success. In the skill's example the listener then runs a completion callback, and that callback proceeds to join the meeting.